**Q: A colleague sent me the Anthropic webinar "How legal teams put Claude to work". I assume it's a hands-on tutorial on everyday use, like running a contract review step by step. Have I got that right?**

No, its focus is broader than that. Anthropic says the session "zooms out from the day-to-day." It looks at AI adoption in legal as a whole: where adoption sticks, where it stalls, and what separates the teams getting real leverage from the ones still piloting. Anthropic also promises a clearer view of what "good" looks like for legal AI adoption today, drawing on examples from law firms and in-house teams that are getting real leverage.